**Q: We rolled out Claude Code to our engineers a while ago. Is there any built-in way to see whether people use it and whether it changes how fast we ship?**

Yes. Claude Code provides analytics dashboards for organizations. They help you understand how developers use the tool, follow adoption, track contribution metrics, and measure the effect Claude Code has on engineering velocity. Which dashboard you open depends on your plan: Claude for Teams and Claude for Enterprise customers go to claude.ai/analytics/claude-code, while API customers on the Claude Console go to platform.claude.com/claude-code. Contribution metrics, meaning pull requests and lines of code shipped with Claude Code assistance, are in public beta on the Teams and Enterprise plans and need a GitHub connection.